**Handover note: adding a search domain to our Claude Managed Agents research agent**

Our agent is created from Python and runs in a cloud environment with `limited` networking. This is the definition, with `client = Anthropic()` already built:

```python
agent = client.beta.agents.create(
    name="Research Agent",
    model="claude-opus-5-6",
    tools=[{
        "type": "agent_toolset_20260401",
        "configs": [{
            "name": "web_search",
            "allowed_domains": ["docs.example.com", "arxiv.org"],
            "user_location": {
                "type": "approximate",
                "country": "US",
                "timezone": "America/Los_Angeles",
            },
        }],
    }],
)
```

`allowed_domains` holds search to the listed sites, and `user_location` localizes the results.

Before adding a domain, check the environment's `allowed_hosts`. Because networking is `limited`, every `allowed_domains` entry of an enabled web tool has to be within that list. Otherwise creating a session fails with a 400 error, and so does a session update that introduces the entry. Either extend `allowed_hosts` or take the entry back out.

After the call, print what the returned agent holds:

```python
for tool in agent.tools:
    if tool.type == "agent_toolset_20260401":
        print(json.dumps([config.to_dict() for config in tool.configs], indent=2))
```

The `type` check finds the toolset, and `to_dict()` makes each config serializable.

Anyone doing this from another SDK should expect different casing. Go and C# use `Configs`, `AllowedDomains`, `BlockedDomains`, `AllowedHosts`, `UserLocation` and `MaxContentTokens`. Java and PHP use `allowedDomains`, `blockedDomains`, `allowedHosts`, `userLocation` and `maxContentTokens`.